**Is Claude Mythos 5 covered for interleaved thinking on Google Cloud's Anthropic managed option?**

It is. On Claude Models on Google Cloud (Anthropic managed), interleaved thinking, meaning Claude's reasoning between tool calls, is available for Claude Mythos 5 as well as Mythos 5.1 and Mythos 5.2, in both the Messages API and Managed Agents.

The other models with the same coverage are Claude Fable 5.2, Fable 5.1, Fable 5, Opus 5.6, Opus 5.5, Opus 5, Opus 4.8, Opus 4.7, Opus 4.6, Sonnet 5.6, Sonnet 5.5, Sonnet 5, Sonnet 4.6 and Haiku 5.5. For Claude Opus 4.5 and Claude Haiku 4.5, the feature is in beta on the Messages API and works only with extended thinking, which is deprecated.